**Is Claude's PubMed connector working from an old snapshot of the database? I need to know how fresh the results are and where they come from.**

It isn't a snapshot. PubMed is updated daily, and the connector gives Claude real-time access to the latest available data from the NCBI databases.

All of the data comes from three official NCBI sources: PubMed (the National Library of Medicine's MEDLINE database), PubMed Central (the free full-text archive of biomedical literature), and the NCBI E-utilities API (the official programmatic access to NCBI databases). One caveat applies: the data may not reflect the most current or accurate data available from the National Library of Medicine (NLM).